# Comparison: the kinds of testing in the Claude Code base action

The Claude Code base action (the `base-action` part of anthropics/claude-code-action) has three kinds of tests, according to its CLAUDE.md, and they differ in scope.

| Kind of test | Subject or location |
|---|---|
| Unit tests | Configuration logic |
| Integration tests | Prompt preparation |
| Full workflow tests | `.github/workflows/test-base-action.yml` |

Prompt preparation is also the name of one of the action's two core components. It sits in `src/index.ts` and runs Claude Code with specified arguments. The other core component is the action definition in `action.yml`, where the inputs, the outputs and the composite action steps are defined.

There are also two different ways for a developer to test on their own machine.

**One test file through Bun.** Passing a file path to `bun test` runs that specific file:

```
bun test test/prepare-prompt.test.ts
```

**The action through a local workflow run.** The following script automates the setup for local testing:

```
./test-local.sh
```

This second route uses the `act` tool, which runs GitHub Actions workflows locally, and it requires the `ANTHROPIC_API_KEY` environment variable.

The two local routes suit different questions. A developer interested in what a single test file reports can pass its path to Bun. A developer who wants to test the action as a GitHub Action uses `test-local.sh` with the environment variable in place.